Someone building a warehouse picking assistant wants Claude to call a server on his workstation, and he would rather not paste the secret token into a file he commits. The Docker Compose quickstart for MCP tunnels, a Claude Platform feature in research preview, passes the token through from the shell. He exports `TUNNEL_TOKEN`, copied from the tunnel's **Connection** section in the Claude Console, and the `cloudflared` service lists only the variable's name:

```yaml
  cloudflared:
    image: cloudflare/cloudflared@sha256:0e56c13c7058fcef9c4f0e7d83372f82330548dbf8f8b366f3d8b506526d93b2
    command: tunnel --no-autoupdate run --url http://localhost:8080
    environment:
      - TUNNEL_TOKEN
    network_mode: "service:mcp-proxy"
    restart: unless-stopped
```

The image is pinned by digest. `network_mode` names `mcp-proxy`, the other half of the tunnel stack, and the command's `--url http://localhost:8080` matches the port on which that proxy listens.